An application that moves among Claude Haiku 5.5, Sonnet 5.5 and 5.6, Opus 5.5 and 5.6, Fable 5.1 and 5.2, and Mythos 5.1 and 5.2 uses every model with preserved thinking, the feature governing reuse of reasoning sent back from previous turns. For Messages API calls, that whole set is listed on Microsoft Foundry (hosted on Anthropic), Amazon Bedrock (bedrock-runtime), both the Google managed and Anthropic managed versions of Claude Models on Google Cloud, and the Claude API itself.